**I've got lots of MCP tools connected, and `/context` seems to list fewer rows now. Am I right that Claude Code trims it on purpose?**

You are. Claude Code 2.1.319 improved `/context` at the terminal so that the table Claude reads stays short. Two rules do the trimming. Each list in the table keeps only its 10 largest rows. In addition, MCP tools that load on demand share a single row per server until they are called. A server with many on-demand tools that haven't been called yet therefore takes up one row rather than one row per tool.